A craft-brewery labeling tool holds each new customer approval until a staff member clicks "Confirm", often an hour later. By then the final step always fails.

With Linked billing, a Claude Platform OAuth beta for charging Claude API usage to customers, the authorization code expires after 5 minutes, so the exchange belongs in the callback handler itself. No SDK covers `auth.claude.com`; the Python below posts JSON with `httpx2`, which comes with the Anthropic SDK. The `code_verifier` is the PKCE secret stored when the approval began, and `redirect_uri` must be the one from the pushed authorization request. The client assertion is read from the file named in `CLIENT_ASSERTION_FILE`.

```python
import os
from pathlib import Path

import httpx2


def exchange(code: str, code_verifier: str):
    assertion_file = Path(os.environ["CLIENT_ASSERTION_FILE"])
    return httpx2.post(
        "https://auth.claude.com/v1/oauth/token",
        json={
            "grant_type": "authorization_code",
            "code": code,
            "code_verifier": code_verifier,
            "redirect_uri": "https://app.example.com/claude/billing/callback",
            "client_id": "clid_01ABcDeFgHiJkLmNoPqRsTuV",
            "client_assertion_type": "urn:ietf:params:oauth:client-assertion-type:jwt-bearer",
            "client_assertion": assertion_file.read_text().strip(),
        },
        timeout=10,
    )
```